**Why did the hints get longer?**

A chess-training site uses the Claude API to give one-line hints. To speed them up, the developer switches off the model's reasoning step, and hints now arrive as paragraphs that walk through several candidate moves.

This is a known effect of turning thinking off. The setting, which only some models accept, removes thinking tokens, but some Claude models then move their reasoning into the visible reply. The behavior depends on the model, so it has to be tested on the one being used.

When testing thinking off, the developer should record output tokens per task next to the seconds, for both versions, on the same eval. A rise in output tokens shows that reasoning has shifted into the reply. Answer quality needs checking as well, since disabling thinking can cost a large share of it.